Writers on a horror anthology platform pick their own Claude model from a dropdown. The developer wants cheaper resends after a refusal and needs to know which dropdown entries qualify, instead of guessing from model names.

The feature is fallback credit, in beta on Claude Platform with the header value `fallback-credit-2026-07-01`. It bills the tokens that a refused request read from its cache at the fallback model's cache read price on the retry. Ten model IDs are listed as supported:

```
claude-fable-5-2
claude-fable-5-1
claude-fable-5
claude-mythos-5-2
claude-mythos-5-1
claude-opus-5-6
claude-opus-5-5
claude-opus-5
claude-sonnet-5-6
claude-sonnet-5-5
```

These IDs can serve as the app's allowlist. A supported model alone is not enough: a refusal carries a credit token only when its request was sent with the beta.